**Q: Writing a platform matrix for management. For passing a plain JSON schema to Claude, which rows get "stable" and which get an asterisk?**

Every row gets "stable". Structured outputs with a raw JSON schema, where Claude's response follows a schema sent as plain JSON, have stable status on all seven listed platforms:

- Claude API
- Amazon Bedrock
- Amazon Bedrock (bedrock-runtime)
- Claude Platform on AWS
- Claude Models on Google Cloud (Anthropic managed)
- Claude Models on Google Cloud (Google managed)
- Microsoft Foundry

Amazon Bedrock and its bedrock-runtime variant are separate entries, as are the two Google Cloud forms, and Claude Platform on AWS is listed separately from Bedrock. None of them is marked beta.